A `PreToolUse` hook can defer a tool call, and version 0.3.349 of the Claude Agent SDK for TypeScript changed one case of that. If the deferred call sits in a non-streamed response, as happens after a failed stream, and the response holds other calls too, the deferred call is refused. Claude is then told to retry that call alone.